Olu's merge gate reads only the bug counts from Claude's review, and it hit an error after a teammate's clean rebase. The check run had no counts at all.

With Code Review, the managed service that reviews GitHub pull requests, a gating script should read the `Claude Code Review` check run's title before its counts:

```bash
gh api repos/OWNER/REPO/check-runs/CHECK_RUN_ID --jq .output.title
```

Olu's script then handles the cases in this order. If the title starts with `Code review not repeated`, Code Review kept an earlier result whose Important findings are still open and omitted the severity line that holds the counts, so the job fails. If the title ends with `no new changes`, the job passes without reading counts. Next, if `normal`, the count of Important findings, is above zero, the job fails. A missing severity line after that means no verdict, not zero findings.